The string `aws-external-anthropic` has two roles on Claude Platform on AWS, the Anthropic-operated service reached through AWS infrastructure. It is the service name under which requests are signed with SigV4, AWS's signing scheme. It also opens the endpoint's host name:

```
https://aws-external-anthropic.{region}.api.aws/v1/...
```

The `{region}` placeholder stands for the AWS region, a required setting that comes from `AWS_REGION` or a constructor argument and has no default.